# The Building with the Claude API course on Claude Academy

Claude Academy, at academy.claude.com, hosts a course named "Building with the Claude API". It is organized into ten modules, in this order:

1. Accessing Claude with the API
2. Prompt evaluation
3. Prompt engineering techniques
4. Tool use with Claude
5. RAG and Agentic Search
6. Features of Claude
7. Model Context Protocol
8. Anthropic apps - Claude Code and computer use
9. Agents and workflows
10. Final assessment

The opening module, Accessing Claude with the API, has eight lessons. It starts with accessing the API, getting an API key and making a request. Multi-turn conversations, system prompts and temperature come next, and the last two lessons are response streaming and structured data. A quiz follows, titled "Quiz on accessing Claude with the API". Claude Academy labels it Quiz 1 of 8 and lists it at 6 minutes.

After that quiz, the next lesson is Prompt evaluation, which opens the module of the same name. "Eval" is the short form of evaluation used in its lesson titles. The module presents a typical eval workflow, then generating test datasets and running the eval. It ends its lessons with two approaches to grading, model based grading and code based grading, and has a quiz of its own.

The total of eight quizzes includes the Final Assessment, which sits in the last module. The other seven belong to individual modules. The course also has a completion badge, listed after the Final Assessment.